If a turn is missing from a stored Claude API message thread, a fallback model may have written it, as those turns aren't saved. Threads also demand consistency: all requests include the fallback setting or none do, and even then a backup model may be passed over. With the tool runner, non-streaming calls work, while streaming ones risk failing once another model has taken over. The setting in question is `fallbacks`, from the server-side fallback beta that retries refused requests.